**Claude Opus 4.8, Fable 5 and Mythos 5: partial mid-conversation support**

Claude Opus 4.8, Claude Fable 5 and Claude Mythos 5 support two of the Claude API's ways to change a conversation while keeping the prompt cache: mid-conversation system messages (`{"role": "system", "content": "..."}` in `messages`) and the beta `tool_addition` / `tool_removal` blocks. They are absent from the model list for the effort message, the system message with `output_config` that is gated by the `mid-conversation-output-config-2026-07-01` beta header. The effort form therefore covers fewer models than those other mid-conversation forms do.